An engineer builds an agent on the Claude API that investigates failing builds. It reads logs, searches the repository and runs tests through tool calls. Users watching the console see long silent stretches and ask whether the agent has hung.

The `display` field on the thinking configuration decides what a streamed response carries while the model thinks. For an agent interface, it can stream the short progress notes that some Claude models write between tool calls. Showing them in the console lets users follow the investigation as it moves from one tool to the next.

Only some models write these notes, so the engineer should check that his model does and which `display` value selects them. He then streams the requests and renders the notes as they come. The change affects how the wait feels, so he measures time until users first see anything, alongside time to finish.